A transportation agency's engineering division and its communications office both use Claude, and Devon, who administers the deployment, keeps hearing the same request: each group wants its own headcount, its own spending limits and its own settings. Neither wants a second way of logging in.

Claude for Government meets this need with organizations. An organization is a workspace that holds a set of users, a set of seats, its own spend caps and its own product settings. Devon can make engineering one organization and communications another, and each carries those four things separately. Sign-in and provisioning are not separate, because all organizations share the tenant's setup for both. As a tenant administrator, Devon creates each one from the **Add organization** section of the Organizations page.